**Where Claude Code gets the plugins it installs**

Suppose a team keeps a catalog of its plugins in a git repository, publishes the catalog at a URL, or stores it at a path on the local disk. Claude Code can fetch a catalog from any of those three places, and once that catalog is registered on a machine, its plugins become installable there. Such a catalog of plugins is what Claude Code calls a marketplace.